**Decision guide: does a video task fit the VideoRecompress Studio plugin?**

Four questions help match a task against what the Claude marketplace listing on claude.com says about the VideoRecompress Studio plugin.

*What computer holds the videos?* The plugin is described as letting an AI agent use VideoRecompress Studio on a Windows PC. The work runs locally on the user's files, and one of the plugin's two components, Videorecompress Studio, is labelled as running on the user's computer.

*What is being asked for?* The other component, contenta-video, is described as being for use when someone asks to shrink videos, to convert them to the H.265/HEVC, AV1 or VP9 video formats, or to prepare videos for WhatsApp. A request such as "convert this recording to VP9" or "get this clip ready for WhatsApp" matches those stated uses.

*How many files are involved?* Both a single video and an entire folder are within scope. According to the listing, the plugin shrinks one file or a whole folder with H.265/AV1 and GPU encoding, in which the graphics processor does the encoding work.

*Which tool does the compression?* The contenta-video component compresses and re-encodes the files through the VideoRecompress Studio CLI, the product's command-line interface, which is named `videorecompress`.

As an example, a person with a folder of videos on a Windows PC who asks an AI agent to convert them to AV1 meets each of these points. The platform is Windows, AV1 conversion is a stated use of contenta-video, and whole folders are supported.